A physician planning her first trial wonders how long the bibliography of the protocol will be and where the citations will come from. She is working through the clinical-trial-protocol skill, a Claude Code skill in Anthropic's anthropics/healthcare GitHub repository that builds a preliminary protocol in steps.

Step 4 sets the size. It tells Claude to generate Section 11, References, at 60-150 lines, with this instruction: "Generate 30-60 references organized by category using Step 1 research data."

Two things follow for her. The bibliography is grouped by category, such as FDA guidance documents and similar clinical trials, instead of being one undivided list. The material also comes from research gathered earlier in the workflow, and Step 4 lists `waypoints/01_clinical_research_summary.json` among its required files. The protocol that contains these references remains a draft needing professional review.